Conditional Access policies such as **Require compliant device** evaluate a device-identity claim, and Claude Desktop supplies it through brokered sign-in, which goes through the operating system's account broker on Windows and macOS devices meeting the brokered sign-in requirements. In the Entra app for the Claude for Government Microsoft 365 connector, two redirect URIs enable this: `msauth.com.anthropic.claudefordesktop://auth` and `ms-appx-web://Microsoft.AAD.BrokerPlugin/APPLICATION_CLIENT_ID`. Browser sign-in instead returns to a temporary local listener, never leaving the device, through `http://localhost`. The whole set of three belongs in the registration even if the need for brokering is uncertain.